**Claude Mythos 5.2 and mid-conversation edits**

Claude Mythos 5.2 returns a 400 error for a request that fails the prefix check, the test that detects changes to `system`, `tools`, or earlier messages when thinking blocks are sent back. On Amazon Bedrock, this error is a breaking change from Claude Mythos 5.1. If your code makes any of those changes between requests, run the prefix check test against `claude-mythos-5-2` and fix every `prefix_binding_mismatch` entry.